**New to Claude computer use. Will the SDK shrink my huge screenshots for me, or do I need to worry about size?**

Sizing is up to you. With the beta computer toolset in the Python and TypeScript SDKs, the SDK neither inspects nor resizes images. When an image exceeds the model's limits, the Claude API rejects it and the run ends. Scale every image inside your driver, the `BetaAbstractComputerToolset20260801` subclass, before returning it. That applies to `zoom` results as well as `screenshot` results.

Long runs add a second constraint. A single request can end up carrying more than 20 images, and past that count the API applies a stricter limit to each of them. Plan your image size and how you manage screenshot history with that threshold in mind.